A `tool_reference` block is a pointer to a tool that Claude discovered through tool search in the Claude API, and the API expands it into the tool's full definition before Claude sees it. Expansion applies across the entire conversation history, not just the latest turn. As a result, a tool found early in a conversation remains usable in later turns, and Claude can call it again with no new search.

```json
{ "type": "tool_reference", "tool_name": "get_weather" }
```